**We use SSO for Claude Enterprise, so I assume changing roles from Python is impossible. Right?**

Not necessarily. The block applies when your identity provider manages roles, which means advanced SSO or advanced SCIM provisioning. In that setup, an Admin API role update returns 400. Otherwise the call below is available, with `ANTHROPIC_API_KEY` set to your Enterprise Admin API key:

```python
import anthropic

client = anthropic.Anthropic()

user = client.organization.users.update("user_01AbCdEfGhIjKlMnOpQrSt", role="managed")

print(f"{user.id} now has role {user.role}")
```

Only two role values are accepted: `user`, a standard member, and `managed`, a member whose permissions come from the custom roles attached to their groups. The key needs `write:members`, plus `write:rbac_groups` for `managed`. Members who hold `owner`, `membership_admin` or `primary_owner` can't be changed this way.